**Q: We already look things up in Dext every day. What changes if we hook it up to Claude, and what sort of thing would I type?**

The Dext connector for Claude brings your practice data into Claude, so you can ask questions across your whole client portfolio instead of clicking through it. According to its Claude marketplace listing, the answers are grounded in live Dext data. The listing's example questions are "which clients have high-severity data health issues?", "what's the VAT position for my practice this quarter?" and "where did the team's time actually go last month?" Those three touch data health, tax position and team capacity.